A postdoc in a plant genetics lab has been pasting questions into Claude now and then, mostly to reword emails or recall a statistics term. She suspects there is a more deliberate way to bring AI into her research, but the tips she collects from colleagues are scattered and never add up to a method. She wants something organized that she can follow from beginning to end.

Claude Academy offers a course for this called AI Fluency for Scientists. It is currently in beta. The course is a structured program that teaches a scientist how to approach their work in an AI-fluent way, so it replaces her loose collection of tips with an ordered sequence of lessons. She can find it on Claude Academy at academy.claude.com/courses/ai-fluency-for-scientists and work through it from there.